"Claude for Nonprofits: An Admin's Guide to Data Handling and AI Policy" is an Anthropic webinar that presents a one-page AI use policy template. The template sorts uses into three groups: what is encouraged, what is off-limits, and what needs asking first. The session also shows how to get the policy drafted and signed in a week, and it starts that process from an easier way to get staff input.